**When I'm working with Adobe Workfront through Claude I mostly know people and projects by name. Does the plugin have anything for looking those up?**

Yes. The Adobe Workfront plugin for Claude lists six lookup tools covering users, teams, projects and region. Users are covered by `approvals_get_current_user` and `approvals_find_user_by_name`. Teams have one tool, `approvals_find_team_by_name`. Projects can be found by name with `approvals_find_project_by_name` or retrieved by owner with `approvals_get_projects_by_owner`. The sixth tool, `approvals_get_adobe_region`, gets the Adobe region. Three of the six search by name, one each for users, teams and projects, which fits the way you describe working. All six carry the `approvals_` prefix in the plugin's Claude marketplace listing.